A webmaster for a community choir wants rehearsal calls to appear on the group's site. She doesn't know Zoom's product names and would simply type "add zoom to website".

That exact phrase is among the triggers listed by `build-zoom-meeting-sdk-app`, the Zoom Meeting SDK reference skill in the Zoom plugin in Anthropic's anthropics/knowledge-work-plugins repository. The triggers sit in the front matter at the top of the skill file, and they cover building, failures and display concerns. This is part of the list:

```yaml
triggers:
  - "embed zoom meeting"
  - "add zoom to website"
  - "meeting sdk"
  - "join meeting programmatically"
  - "meeting bot"
  - "joining meeting timeout"
  - "join meeting failed"
  - "waiting room"
  - "hide meeting password"
```

If her embed later refused to connect, the phrases "join meeting failed" and "joining meeting timeout" belong to the same skill.